Staff at a film post-production house pick a show from a dropdown, and the tool is meant to list the cloud sessions for that show. The developer passes the dropdown's label, "Season 3", straight into the request and gets a 400.

The call is the Compliance API's remote session list, `GET /v1/compliance/apps/sessions/remote`, where remote sessions are those that run in the cloud. Its `project_ids[]` filter expects project IDs. When the endpoint cannot apply the filter, it returns a 400 with type `invalid_request_error`, and a display name is one such case:

```text
project_ids[] holds a value that is not a valid project id.
```

Resending the same request does not help. The dropdown should carry each show's project ID, and the request should send that value. Other `project_ids[]` failures share this status and type, so the message tells them apart, although its wording might change over time.